A developer at an HVAC service company has heard that a few lines of code cut an agent's cost by 39%, and wants to copy the trick for a bot that searches equipment manuals job after job.

The trick was a prune that Anthropic tested: a short function in an issue-triage agent's own code. At each task boundary, it replaced every search result longer than 2,000 characters with a one-line extract. The 39% saving came on the long run; the 20-issue run saved little or nothing. Both ran on an earlier model without preserved thinking.

The model decides whether copying is safe. Claude Haiku 5.5, Claude Sonnet 5.5, Claude Opus 5.5 and Claude Fable 5.2 have preserved thinking, where editing an earlier tool result invalidates later thinking blocks and can bring a 400 error. On those models, the bot should use server-side compaction on the Claude API instead.